**Why a grader might pass weak work**

A checking agent that is never asked to prove anything will wave through what it receives. The remedy lies in the criteria: require the checker to come back with evidence, and draw lines it can test, such as "a $/kW figure or a % of operating cost" or "the SEC filing itself, not a press release." In one Claude Cookbook run published May 3, 2026, that second line caused an 8-K press-release exhibit to be rejected where a 10-K or 10-Q was required. These criteria belong in the rubric you write for Outcomes, a Claude Managed Agents beta feature.